The QuickDesign skill's avatar reference (anthropics/claude-plugins-community) lists the conditions under which edit-style prompts, those that modify the uploaded photo in place, are the default for user-generated-content (UGC) work. The avatar is a real creator selfie or lifestyle photo. The setting stays the same between that photo and the video segment. Only one local change is needed, such as a held product, a pose change or a state change. And the user wants output that looks like a real social post, not an AI-generated render.